**401 `authentication_error` from an earlier connection's token**

`authentication_error` (`401`) is one of two errors that an outdated customer access token can cause in linked billing (Claude Platform OAuth, beta); the other is 403 `user_profile_billing_not_authorized`. Each token is valid solely for the connection that issued it, and linking again doesn't revive it once that connection has ended. Switch to the access token of the new connection. If the status reads `connected`, the token is current and the connection isn't brand new, give a refused request's ID to Anthropic support, or to your account team if you have one.